Small nonprofits use a grant-writing assistant to draft applications, and its developer has been downloading funder pages with a hand-written script and pasting the text into prompts. Claude's web fetch tool in the Messages API can replace that script. Web fetch is a server tool: the API retrieves the page during the request and inserts the result into the conversation.

With the tool in `tools`, a model such as `claude-opus-5-6` fetches when the request points at a specific page or document. A URL typed by the user counts, so "Summarize this article: `<url>`" leads to a fetch. A URL returned by an earlier tool call, such as the app's own funder lookup, counts too.

```python
tools=[{"type": "web_fetch_20250910", "name": "web_fetch"}]
```

Sites rendered dynamically with JavaScript aren't supported. The tool belongs in trusted environments or with non-sensitive data, because untrusted input next to sensitive data creates an exfiltration risk.